Residents ask a city recycling chatbot what goes where, and the design calls for the supporting sentence to be highlighted in the displayed guide. The developer has been searching the guide for matching words, which picks the wrong spot when a phrase repeats.

Claude API citations return the position directly. When the guide is sent as a plain text `document` block with citations enabled, each citation has the type `char_location`. For the text "Bins are collected on Tuesday. Glass goes in the green box.", a citation of the second sentence looks like this:

```json
{
  "type": "char_location",
  "cited_text": "Glass goes in the green box.",
  "document_index": 0,
  "document_title": "Recycling Guide",
  "start_char_index": 31,
  "end_char_index": 59
}
```

`start_char_index` is 0-indexed and `end_char_index` is exclusive, so the highlight stops before character 59. The `cited_text` field holds the exact passage and is not counted toward output tokens.